A client service associate named Tomás is gathering papers to send a prospective client after a first meeting. In the folder he finds a document headed with the prospect's name and full of account figures, and he wonders whether it belongs in the envelope.

It does not, if it follows the analyst handoff template from the prospect-intake skill in Anthropic's Claude for Financial Advisors plugin. The header settles the question:

```markdown
# [Prospect Name] — Analyst Handoff
**Prepared:** [date] · **Advisor:** [name] · **Internal use only — not for prospect distribution**
```

The title carries the prospect's name, and the next line gives the prepared date, the advisor's name and the internal-use marking. The footer describes the audience and the routing: "Internal document for the analyst team building the full proposal. Does not route through /compliance." Tomás sends the document to the analysts and leaves it out of the prospect's package.